Priya maintains an inventory service and wants a coding agent to work on it for hours at a stretch. She would rather read and adjust the controls around the agent than build them all from nothing.

Anthropic's GitHub repository anthropics/cwc-long-running-agents has a starting point for her. Its `claude-code-config` directory holds example implementations of long-running agent primitives, written as native Claude Code hooks. The primitives are small mechanisms, such as a kill switch that halts tool calls and a gate that demands evidence before a test is marked as passing.

Priya copies the directory's `.claude/` folder into her project. Because the files are examples and a starting point, she then adapts the file paths and matching rules to fit her own codebase.